Managed mode is the Helm chart's name for programmatic access in MCP tunnels on Claude Platform (research preview), and it is the default, `setup.enabled: true`. The setup component, a binary in the `mcp-proxy` image, authenticates to the Tunnels API through Workload Identity Federation. It then fetches the tunnel token, generates a CA and server certificate locally, and registers the CA. No long-lived secret is copied by hand. The mode requires a federation rule with the `workspace:manage_tunnels` scope.